**Development commands in claude-code-action**

The claude-code-action repository, home of Claude Code Action, runs on Bun and not on Node, so its tests are started with `bun test` instead of `jest`. Its CLAUDE.md lists four commands:

```bash
bun test                # Run tests
bun run typecheck       # TypeScript type checking
bun run format          # Format with prettier
bun run format:check    # Check formatting
```

The tests kept in this repository are unit tests. Integration testing takes place in a separate repository named `install-test`.